Ines makes ceramics, and the photos her campaign brief mentions sit on her Desktop. They have to reach her design account first. The Canva API reference in the canva-creator skill, part of Anthropic's small-business plugin, describes a three-step asset upload.

Step 1 initializes the upload, sending the base64-encoded filename as `name_base64`:

```
POST /asset-uploads
{ "name_base64": "<base64(filename)>", "types": ["image/jpeg"] }
```

The response holds a job ID and a presigned `upload_url`. Step 2 sends the raw file bytes to that address:

```
PUT <upload_url>
Content-Type: image/jpeg
Body: <raw file bytes>
```

Step 3 polls `GET /asset-uploads/{job_id}` until `status == "success"` and captures `asset.id`.

The maximum file size is 100 MB, and the supported types are `image/jpeg`, `image/png` and `image/webp`. User asset upload needs a Pro, Teams or Enterprise tier.